Lena, an endpoint administrator at a software vendor, wants analysts to see shell commands and tool-server calls in their SIEM, and she has no use for metrics. This `env` block in Claude Code managed settings exports events only, with full tool detail for MCP and Bash auditing:

```json
{
  "env": {
    "CLAUDE_CODE_ENABLE_TELEMETRY": "1",
    "OTEL_LOGS_EXPORTER": "otlp",
    "OTEL_LOG_TOOL_DETAILS": "1",
    "OTEL_EXPORTER_OTLP_LOGS_PROTOCOL": "http/protobuf",
    "OTEL_EXPORTER_OTLP_LOGS_ENDPOINT": "https://siem.example.com:4318/v1/logs",
    "OTEL_EXPORTER_OTLP_HEADERS": "Authorization=Bearer your-siem-token"
  }
}
```

The endpoint and token are placeholders for her own values. `OTEL_LOG_TOOL_DETAILS` adds command strings, server and tool names, and tool input, which can be as sensitive as the session, so the receiving collector must be approved to hold them. Sessions that export to the Enterprise Admin Console's collector skip this block and are forwarded to the SIEM from that collector.